A developer who wants to download the plan behind a finished workflow run will find no request that does it. In the Claude Managed Agents beta, the dynamic workflow that an agent wrote to organize a run's phases and threads is absent from every stream and every endpoint. Searching the session's events for the full text is therefore wasted effort; getting the dynamic workflow means asking the agent that authored it.